**Per-message effort: mechanism and requirement**

Per-message effort lets a Claude Messages API conversation switch to another effort level (how many tokens Claude spends responding) for its later turns. The new level is set by placing a `system` message in the `messages` array. The prompt cache is kept. The model must support the feature: Claude Sonnet 5.5 does on supported platforms, except that with `between_tools` thinking a different level returns a 400 error.